**Five assumptions about effort that lead to the wrong setting**

Effort, passed as `output_config.effort` in the Messages API, trades thoroughness against token use. Each assumption below holds up poorly once the model version is considered.

**"The default is the recommended level."** On Claude Sonnet 4.6 they differ. An unset request gets `high`, and unexpected latency may follow, while `medium` is advised for most applications, including code generation and tool-heavy workflows. `high` is for complex reasoning where quality comes before speed or cost.

**"A level means the same on every model."** Claude Sonnet 5 at `medium`, its cost-saving step down, is comparable to Claude Sonnet 4.6 at `high`. Its default on both the Claude API and Claude Code is `high`, suited to complex reasoning, coding and agentic tasks.

**"Hard coding work has to jump from `high` to `max`."** Claude Sonnet 5 has `xhigh` in between for the hardest coding and agentic tasks. On that model and on Claude Sonnet 4.6, `max` is for needing the absolute highest capability with no limit on token spending.

**"`xhigh` is only for code."** Claude Opus 4.7 also uses it as the start for exploration: repeated tool calls, detailed web search and knowledge-base search. Token usage rises meaningfully above `high`, which often balances quality and efficiency best. `medium` serves the average workflow that needs lower costs.

**"`low` takes the same prompt as any other level."** On Claude Opus 4.7, `low` is best for short, scoped tasks, and a task with multiple sections should come with an explicit checklist. If latency forces `low`, add a line such as "This task involves multistep reasoning. Think carefully before responding."